Codename goose, Block's open source AI agent, saved most of the company's engineers a substantial amount of time each week, according to results in Anthropic's case study of Block. With Claude in Databricks powering the internal deployment, Block reported that 75% of its engineers were saving 8 to 10+ hours every week by using goose, which it said accelerated velocity and cut down on busywork.